`CLAUDE_CODE_NO_FLICKER` and `CLAUDE_CODE_DISABLE_ALTERNATE_SCREEN` are environment variables that take precedence, for one session, over Claude Code's `tui` setting, the key that chooses between the fullscreen and classic terminal renderers. `CLAUDE_CODE_NO_FLICKER=1` turns the fullscreen renderer on. `CLAUDE_CODE_NO_FLICKER=0` turns it off, and so does `CLAUDE_CODE_DISABLE_ALTERNATE_SCREEN=1`. With both variables set, Claude Code turns fullscreen off.